**One of my coworkers has been DMing Claude in Slack without ever signing in to Claude. How long does that last before it cuts off?**

It lasts until they reach the first of three limits. Claude Tag, Claude's Slack app, can answer one-to-one DMs from a workspace member who hasn't connected a Claude account and bill that work to your organization. Each such member has their own limits:

- **Time:** 7 days, counted from their first DM billed to your organization.
- **Spend:** $50 of usage, or your organization's **Default spend limit** when that amount is lower.
- **Sessions:** 50 sessions.

Reaching any single one ends it, so a heavy user can run out of spend or sessions before the week is over. From that point Claude stops answering that member's DMs on your organization's bill.